**Finding out what ran out: space or inodes**

After Claude Code reports a problem such as `Disk full:` or `Nearly out of inodes:`, you need to know which volume is affected and what it lacks. Take the temporary directory from the message, for example `/tmp/claude-501`, and query it from your shell on macOS or Linux. The volume and its fill level come from `df -h <dir>`. The count of free inodes, of which each file consumes one, comes from `df -i <dir>`:

```bash
df -i /tmp/claude-501
```